Salesforce is one of four CRM connectors recognized by Anthropic's small-business plugin, but it arrives by a different route. The owner adds it as a custom connector; it does not come through the plugin manifest. The reason given in the plugin's connector-neutrality file is that Salesforce's Headless 360 server has a per-org address and OAuth client. After the owner has added it, Salesforce is a peer of HubSpot, Monday.com and Zoho CRM.